Hotel chains license a concierge chatbot that runs on Claude. The vendor's onboarding script vets a new chain, flags its record as eligible and instantly emails "You're live" to the chain's manager.

That email goes out too early. In Enterprise Frontier Safeguards (EFS), the beta that puts customers' safety data in a bucket held by the platform or the customer, the flag is only one step. Where customers must be eligible, the vendor runs the check on its own systems and marks the chain's user profile, the API record that identifies that customer's requests, as eligible. Anthropic then approves or declines it, so the script should wait for that decision.

One arrangement removes the vendor's steps entirely. If Anthropic has told the vendor that its customers apply directly, the vendor doesn't check eligibility and doesn't mark profiles.